**What's the bare minimum I put in `tools` to switch on Claude's tool search? Does the entry need its own schema like my other tools?**

No schema is needed. The tool search tool, which lets Claude discover tools on demand, is enabled by adding one entry to the `tools` list of a Claude API Messages request, and that entry has just two fields, `type` and `name`:

```json
{"type": "tool_search_tool_regex_20251119", "name": "tool_search_tool_regex"}
```

That line selects the regex variant. For natural language search, use the BM25 variant instead:

```json
{"type": "tool_search_tool_bm25_20251119", "name": "tool_search_tool_bm25"}
```

Your own tool definitions go in the same `tools` array, with `defer_loading: true` on those that should wait to be discovered. Both variants are available on Claude 4.5 and later models.